Which description of data handling applies to an Anthropic Interviewer participant depends on when the session was completed. Someone who finished a session of this Claude research survey tool in December 2025 should read the Privacy Center article written for December 2025 sessions. A person whose session was completed on or after March 23, 2026 should instead read the separate article, "Anthropic Interviewer sessions completed after March 23, 2026".